Getting OpenTelemetry spans for requests on Claude Models on Google Cloud (Anthropic managed) takes a destination for the API to send them to. Adding one calls for the `roles/claude.admin` role, and you can do it through the Admin API or the Claude Console. The feature that performs the export is API tracing, which this platform has supported since December 15, 2026.